The `tres-recon-gaps` skill, part of the TRES Finance plugin for Claude Code, treats the asset filter as optional. When the user names specific assets, for example "for ETH and USDC" or "just BTC", Claude notes them, fetches the reconciliation gaps (ledger versus on-chain differences), and then keeps only the rows whose `asset.symbol` matches a requested symbol. That comparison is case-insensitive. When the user specifies no assets, Claude fetches and displays all gaps.